**Does the whole Claude Opus 5 family share one batch price? I'd like a single constant in my cost calculator.**

One constant won't work, because Claude Opus 5 is priced differently from its successors. In the Message Batches API, Claude Opus 5.6 and Claude Opus 5.5 cost $2 / MTok input and $10 / MTok output, with MTok meaning one million tokens. Claude Opus 5 costs $2.50 / MTok input and $12.50 / MTok output.

That higher rate is the one Claude Opus 5 shares with four earlier models: Claude Opus 4.5, 4.6, 4.7 and 4.8. Your calculator needs two groups for these seven models, with 5.5 and 5.6 priced 20 percent below the other five on both input and output tokens.